**How can I see which built-in Skills Anthropic offers?**

*Is there an API call for this, or do I have to know the IDs in advance?*

There is a list call in the beta Skills API. It requires the skills beta header, so the Claude Cookbook Skills tutorial of October 14, 2025 creates a Python SDK client that sends it by default, then filters on `source="anthropic"` to get the Anthropic-managed Skills:

```python
client = Anthropic(
    api_key=API_KEY, default_headers={"anthropic-beta": "skills-2025-10-02"}
)
skills_response = client.beta.skills.list(source="anthropic")
for skill in skills_response.data:
    print(skill.id, skill.display_title, skill.latest_version, skill.created_at)
```

The results are in the response's `data`. Each item there has an `id`, a `display_title`, a `latest_version` and a `created_at` value.